### Keep seeing "WIF" and "federation"

*"What's this federation thing that comes up around `ant` profiles? I run the Claude CLI on a headless backend server and wonder whether it applies to me."*

It does. WIF stands for Workload Identity Federation, the non-interactive way to authenticate for CI, servers and containers. Interactive sign-in with `ant auth login` is meant for local development and scripting on your own machine, so a server workload should use WIF instead.

The link to profiles is the `ant` CLI's profile configuration file, which has a federation block. With the latest version of `ant`, unless you pipe a key or token to the command, requests fail when `--profile` names a signed-out profile that holds no federation settings. `ant auth status` prints which credential source was selected, and federation is among the possibilities.